A school office assistant sends a batch of worksheets to the printer and sees that a chart has come out as rows of vertical bars and dashes. She asks the teacher how a fill-in chart ought to be built.

On the Word path of the `k12-lesson-differentiation` skill (anthropics/k12-teacher-skills), which renders documents from `differentiation.json`, tabular content must be a table block. That covers data tables, "complete the table" tasks and row-and-column organizers:

```json
{"type": "table", "headers": ["Trial", "Result"], "rows": [["", ""]]}
```

A row of empty strings, as shown, renders as ruled writing space. The skill says never to draw a table inside a `text` field, because markdown pipe rows, box-drawing characters, ASCII art and symbol glyphs (■, □) print literally on the page and fail print-safety.